Attaching integrations, a login or a secret to a revision in a Duvo workspace corresponds to three tool names: `attachRevisionIntegrations`, `attachRevisionLogin` and `attachRevisionSecret`. Creating a connection, a credential or a custom integration corresponds to `createConnection`, `createCredential` and `createCustomIntegration`, while `authorizeMcpOAuth` and `checkMcpOAuth` are named for authorizing and checking MCP OAuth. All eight tools are on the Claude marketplace listing for the Duvo plugin.